Kwame runs a two-person game studio and has an agent look over the codebase every night. It never edits anything; it opens files and reports what it finds. He has already capped turns and spending and is looking for another way to bring the cost down.

The `effort` option in the Claude Agent SDK is one more cost lever. For agents that only read files, the recommended value is `"low"`. Kwame's agent is the Claude Cookbook's scheduled repository reviewer, a Python recipe whose reviewer is read-only, so the recommendation applies and he sets `effort` to `"low"`.

This works alongside the bounds at the top of `scheduled_review.py`: `max_turns` caps the loop and `max_budget_usd` caps the spend. To see the effect, he watches the `cost_usd` figure in the summary line over a few cycles, remembering that it is a client-side estimate rather than billing data.